**No client secret field when renewing a customer's token?**

*Every OAuth provider I've used takes a `client_secret`. Where does it go when I refresh a customer's access token for Linked billing?*

The refresh request has no such field. In Claude Platform OAuth (a beta service), your app authenticates to `auth.claude.com` with a client assertion, a JWT from your identity provider. POST five fields as a JSON body. Anthropic's Python sample reads the JWT from the file that `CLIENT_ASSERTION_FILE` names and strips the whitespace:

```python
import os
from pathlib import Path

TOKEN_URL = "https://auth.claude.com/v1/oauth/token"
request = {
    "grant_type": "refresh_token",
    "refresh_token": stored_refresh_token,
    "client_id": "clid_01ABcDeFgHiJkLmNoPqRsTuV",  # your app's ID
    "client_assertion_type": "urn:ietf:params:oauth:client-assertion-type:jwt-bearer",
    "client_assertion": Path(os.environ["CLIENT_ASSERTION_FILE"]).read_text().strip(),
}
```

Each refresh replaces the refresh token that you sent, so store the new one from the response.